When a job splits into independent cases, documents or files, and especially when the total exceeds a single context window, the bulk of it can be handed off. A frontier Claude model keeps control of the loop and handles planning, dispatching and synthesis. What you spend on that model depends on the difficulty of coordinating the parts. This multimodel design on the Claude Platform is named the orchestrator strategy.